# Putting a screenshot, a design brief and a question in one turn

A design-review service written in Rust should ask Claude whether a web page screenshot matches the client's brief. The developer tries listing an image, a document and a sentence in one array, yet a Rust array needs elements of a single type.

In the Anthropic Rust SDK (beta), `MessageParam::user()` accepts an array of mixed content blocks. Image and document blocks each get `.into()`, and the text is created with `ContentBlockParam::text()`:

```rust
let screenshot = tokio::fs::read("homepage.png").await?;
let question = MessageParam::user([
    ImageBlockParam::from_bytes(screenshot, Base64ImageSourceMediaType::Png).into(),
    DocumentBlockParam::from_file_id("file_abc123").into(),
    ContentBlockParam::text("How do these compare?"),
]);
```

`file_abc123` stands for the ID of the uploaded brief. The text block needs no `.into()`. The finished `question` goes to `.messages([question])` on `MessageCreateParams::builder()`, so all three pieces arrive as one user message.